**Getting a `Message` or a `MessageStream` in TypeScript**

The return type that a TypeScript program wants decides which messages method it calls in Anthropic's SDK. Code that needs a `MessageStream` passes a request body, plus options if desired, to `client.messages.stream`. Code that needs a `Message` object from the POST /v1/messages endpoint passes its parameters to `client.messages.create`. Both methods sit directly on `client.messages`.

```ts
// result type: MessageStream
client.messages.stream(body, options?)

// result type: Message
client.messages.create({ ...params })
```